**Q: New to this. Which environment variable do I set so that Claude Code sends the developer's email and our org ID with its OpenTelemetry data?**

Once telemetry export is enabled, you don't need one. Claude Code always includes `organization.id` and `user.email` in its metrics and events when they are available. `organization.id` is the organization UUID and is present when the session is authenticated. `user.email` comes from the user's sign-in or, in a cloud session, from the session's own credentials.

A third attribute works similarly: `terminal.type` is always included when Claude Code detects the terminal. Example values are `iTerm.app`, `vscode`, `cursor` and `tmux`. If detection finds nothing, the attribute isn't there.